**Install to entire organization (Claude Tag on Slack Enterprise Grid)**

**Install to entire organization** is the install choice that fixes Claude Tag being silent across a Slack Enterprise Grid after the Claude app's organization-level authorization was revoked. A Slack org owner or org admin signs into one of the Grid's workspaces, opens Claude for Slack at https://claude.com/claude-for-slack, selects **Add to Slack**, and chooses **Install to entire organization**. The option appears only from inside a workspace, not on the organization-level admin page. The existing app stays installed; installing over it carries the existing settings over.